Carvana's wholesale platform team chose not to adopt the AI Slack bots that the online car retailer had built internally. The team was uncertain how long those tools would be supported and whether another migration would soon follow. According to Anthropic's case study, the same team now relies on Claude Tag in production. When a vehicle's status needs to be found in an internal system, Claude Tag runs the VIN through Carvana's data warehouse to trace where the vehicle is in the process and what state it is in.